A cohort whose germline variants should be called jointly needs two options on the nf-core/sarek command line, according to Anthropic's Bio-Research plugin, which documents version 3.7.1 of the pipeline:

```bash
--tools haplotypecaller --joint_germline
```

The first selects GATK HaplotypeCaller as the variant caller. The second enables joint calling for cohorts and has to be passed explicitly, since false is the default value of `--joint_germline`.